**How do I pull the full history of one case in the Claude Managed Agents MongoDB fraud example?**

In the Claude Cookbook's MongoDB Atlas fraud-review example, you follow the `transaction_id`. Read `lane` and `status` from `transactions`, then `decision`, `reviewed_by` and `confidence_score` from `transaction_decisions`, then the `audit_events` sorted by `timestamp`. The receipt in `mandate_receipts` is looked up by the transaction's `mandate_id`. Decision and audit queries are scoped to the current run with `{"$gte": run_start}`, where `run_start` is the time recorded before kickoff. In this Python (`pymongo`) code, `coll` is the transactions collection and `db` is the database:

```python
case = "txn-review-struct"
txn = coll.find_one({"transaction_id": case}, {"_id": 0, "embedding": 0})
decision = db["transaction_decisions"].find_one(
    {"transaction_id": case, "created_at": {"$gte": run_start}}, {"_id": 0}
)
events = (
    db["audit_events"]
    .find({"transaction_id": case, "timestamp": {"$gte": run_start}}, {"_id": 0})
    .sort("timestamp", 1)
)
if txn.get("mandate_id"):
    receipt = db["mandate_receipts"].find_one({"mandate_id": txn["mandate_id"]}, {"_id": 0})
```